A property-management startup is about to put its tenant assistant in front of real users and must decide whether to rely on a ready-made helper or hand-write the code that answers the agent's tool requests. On Claude Managed Agents, those requests are custom tool calls, which the application executes, and the helper is the SDK's session tool runner.

For a client that real users depend on, use the runner if no call needs approval. Write your own loop, starting from the reference custom tool loop provided for Python and TypeScript, in three cases: a tool involves approvals (permission policy `auto` or `always_ask`), calls take longer than the runner's limit of 325 seconds, or the client is in a language other than Python, TypeScript and Go. This startup sets `always_ask` on its `dispatch_plumber` tool, so it starts from the reference loop.